**How a newly published skill reaches an open pane**

A user of the Claude add-in for Excel, PowerPoint, Word or Outlook need not wait for a reload to get a newly published admin skill. Choosing New chat, beginning a first message (typed or from a suggested prompt), typing `/` at the start of a word, or opening + and then Skills each makes the add-in contact the organization's endpoint. These add to the loads at pane start and the scheduled calls made before the response expires. In Claude for M365 on third-party platforms, they are all calls to the bootstrap endpoint for its `skills` array.